**Q: So in the Bio-Research plugin's GLP-1 example, neither reframing is declared the winner, and it comes down to the person and the lab?**

That's correct. The Parameter Fixation Strategy, in the scientific-problem-selection skill of Anthropic's Bio-Research plugin, takes a proposal to engineer a T cell producing GLP-1 (glucagon-like peptide-1) and splits it two ways: fix GLP-1 delivery and let the solution float, or fix the engineered T cell and let the application float. Its key insight is that the parameter to fix depends on the scientist's own interests and the lab's expertise. The first framing fits a metabolism-lab trainee, the second an immunology or cell engineering trainee. The skill says both can lead to great projects, "but they're DIFFERENT projects."